When a question for Claude concerns one particular Synapse project, file or dataset, the prompt can name that item exactly. Examples include project syn66496696 for an overview of data assets, file syn4553239 for annotations and metadata, and dataset syn68719289 for data lineage. Each of these values, starting with "syn" and followed by digits, is a syn identifier that users of the Synapse.org connector include in their requests.